`DenyAnyoneOutsideMyOrgAndAWS` is a statement in `ManagedAccountResourceControlPolicy`, a resource control policy (RCP) that applies to accounts created with **Sign up for AWS (new)**. Such accounts belong to an AWS organization whose policies AWS itself manages. The statement stops Anthropic from assuming the IAM roles used for customer-owned storage on Amazon S3 under Enterprise Frontier Safeguards (EFS, in beta), so these accounts need an exception for Anthropic. Read "Managed policies for your organization" in AWS's documentation before attempting any change to the policy.